The onboarding script at a solar panel installer switches Claude on in a new crew's Slack channel in the morning, while a separate overnight job grants access. Crew leads who message Claude on day one find that it lacks the tools they were promised.

The missing piece is the Bundle. In Claude Tag, a Bundle is a named set of access, and it is attached to a Slack channel. The Claude Tag API, which is in beta and limited to Claude Enterprise organizations, can do both parts in sequence: set up the channel with `enabled` set to `true`, then attach each needed Bundle immediately afterward. The timing matters because it ensures that the first session in the channel has its tools. For the installer, the fix is to move Bundle attachment out of the overnight job and run it directly after channel setup.